Marta reviews software for a logistics company's security team. Before approving a desktop rollout, she wants to know whether a crash on a dispatcher's laptop could carry that dispatcher's question to Claude, or Claude's answer, back to Anthropic.

The category she is asking about is essential telemetry in Claude Desktop on third-party (3P), the deployment of the Claude desktop app that uses an inference provider chosen by the organization. Essential telemetry is made of three things: crash reports, error stack traces, and performance timings.

These reports hold diagnostic metadata, namely the app version, the operating system, the error type, and redacted stack frames. They never hold prompt or response content. Marta can record in her review that a crash report says what failed and on which version and OS, while the dispatcher's conversation text is not part of it.